Priya runs desktop IT at an architecture firm that is switching Claude Desktop from Amazon Bedrock to Claude Enterprise. Several designers have recurring morning jobs set up, and she wants to know whether those jobs will keep running on their laptops after the switch.

They may not. Once a user can run tasks in the cloud, for example because **Chat and Cowork unified** is on for them, Claude Desktop can move that user's scheduled tasks in the Claude tab to run in the firm's Claude Enterprise organization in the cloud. The move applies to tasks that are switched on, including tasks migrated from Claude (third-party), which is the name for the app running on the cloud provider. One configuration blocks it entirely: if the organization has the HIPAA configuration applied, Claude Desktop doesn't move any tasks.